# Anatomy of a mixed result batch in the Claude API (Python)

Claude can return several `tool_use` blocks in one response, each a request to run a tool with a `name`, an `id` and an `input`. Suppose `claude-opus-5-6` asks a calendar agent both to list a day's events and to create an event, and only the creation fails. This code, written for the Anthropic Python SDK, builds the reply:

```python
tool_results = []
for block in response.content:
    if block.type == "tool_use":
        try:
            result = run_tool(block.name, block.input)
            tool_results.append({"type": "tool_result", "tool_use_id": block.id,
                                 "content": json.dumps(result)})
        except Exception as exc:
            tool_results.append({"type": "tool_result", "tool_use_id": block.id,
                                 "content": str(exc), "is_error": True})

messages.append({"role": "assistant", "content": response.content})
messages.append({"role": "user", "content": tool_results})
```

Here `run_tool` is the application's own function that executes a tool by name. The `try` wraps a single call, so the failed creation becomes one error entry and the listing still runs.

The list ends up with two entries:

| Field | Listing (succeeded) | Creation (failed) |
|---|---|---|
| `type` | `"tool_result"` | `"tool_result"` |
| `tool_use_id` | the listing block's `id` | the creation block's `id` |
| `content` | `json.dumps(result)` | `str(exc)` |
| `is_error` | not set | `True` |

Structurally, the flag in the last row is all that separates the two. Both entries travel in the same user message, placed after the assistant turn that requested them. The code then calls `client.messages.create` again with the updated `messages`, and the cycle continues for as long as `response.stop_reason == "tool_use"`. No separate path exists for failed turns.

On that next request, `claude-opus-5-6` sees the flag together with the exception text. It can call the tool again with corrected input, ask the user to clarify, or explain the limitation.